To register AWS as a federation issuer for Claude API Workload Identity Federation (WIF), a developer needs an address that is unique to the AWS account. After outbound federation is turned on, there are two ways to find it. One is the Get Token Issuer URL field under IAM > Account settings, and the other is a `boto3` call in Python:

```python
import boto3

print(boto3.client('iam').get_outbound_web_identity_federation_info())
```

The value looks like `https://<uuid>.tokens.sts.global.api.aws` and is known as the STS issuer URL.